Sales staff who want to look up a deal, change a record or manage an activity without moving back and forth between applications can put the request to Claude in ordinary language. Claude then works on the live data in their CRM, the system holding customer and deal records. The direct link that makes this possible for Pipedrive users is the Pipedrive connector, offered in the Claude marketplace.